**Q: Which numbers are required in a strip profile made with fsi-strip-profile?**

Anthropic's fsi-strip-profile skill, from the investment-banking plugin in anthropics/financial-services, requires five groups of metrics:

- **Financials:** revenue, EBITDA, margins (%), EPS and free cash flow (FCF) for ±3 years.
- **Valuation:** market cap, enterprise value (EV), and the EV/Revenue, EV/EBITDA and P/E multiples.
- **Growth:** year-over-year growth rates (%).
- **Ownership:** the top 5 shareholders with their % ownership.
- **Segments:** product mix and/or geographic mix as a % breakdown.

The segment requirement can be met with product mix, geographic mix or both, whereas the ownership list is set at five holders.